**Is Claude Haiku 5.5 current, or has a newer Haiku replaced it? I run a high-volume ticket tagger and don't want to move it onto something stale.**

Claude Haiku 5.5 is the latest model in the Haiku line, so you would be moving onto the current one. It suits your workload too: Haiku 5.5 is the suggested starting point when you need the lowest latency and price, including high-volume processing and real-time applications.

Plan the move as a real migration. Haiku 5.5 comes with breaking changes, new features and behavior differences, and Anthropic documents all three for this model. Read through them first, then run your actual tagging prompts and ticket data against Haiku 5.5. Compare accuracy, response quality and edge-case handling before you switch production traffic.